A morning brief ranked by exposure, answers about positions and portfolio companies, what-if scenarios run in the analyst's model, completeness checks on diligence files, and on-demand dashboards: these five jobs make up the main ways portfolio managers and deal partners use Claude, according to the chapter "Front office: Portfolio management and deals" in Anthropic's guide "The AI Investment Firm."